Onboarding a law clinic student with Anthropic's legal-clinic plugin depends on clinic-specific details: the clinic profile, practice areas, jurisdiction, handbook path, supervision style and practice-area templates. These are kept in `~/.claude/plugins/config/claude-for-legal/legal-clinic/CLAUDE.md`. Where the file doesn't exist or its placeholders are unfilled, Claude is instructed to say that the clinic isn't set up and that the student should ask the supervising professor to run `/cold-start-interview` first. This check belongs to the plugin's ramp skill in the anthropics/claude-for-legal repository.